**Isn't spiffe-helper Kubernetes-only? We run bare metal.**

It works outside Kubernetes as well. spiffe-helper is the utility that connects to the SPIRE Agent socket, obtains a JWT-SVID (a signed SPIFFE identity token), saves it to a file, and renews it before expiry. In a pod it runs as a sidecar container. On virtual machines and bare-metal hosts, you install it as a system service next to the workload.

Point the service and the workload at one shared directory, so the workload can read the token that the helper writes. The helper places the file under its `cert_dir` setting. For Claude API Workload Identity Federation (WIF), set `jwt_audience` to `https://api.anthropic.com`, the same audience used in Kubernetes.